A quiz generator for pub trivia nights has two Ruby deployments: one on Claude Platform on AWS, one on Claude Models on Google Cloud (Anthropic managed). Each must be told which workspace it belongs to.

The Anthropic Ruby SDK's clients for both platforms are in beta, ship in the main `anthropic` gem, and accept `workspace_id:` in the constructor:

```ruby
aws = Anthropic::AWSClient.new(workspace_id: "your-workspace-id")
gcp = Anthropic::GoogleCloudClient.new(workspace_id: "your-workspace-id")
```

To keep the ID out of the code, each deployment can set an environment variable instead. The names differ by client: `ANTHROPIC_AWS_WORKSPACE_ID` for `Anthropic::AWSClient`, and `ANTHROPIC_GOOGLE_CLOUD_WORKSPACE_ID` for `Anthropic::GoogleCloudClient`.

Each client also has a gem dependency. The AWS deployment needs `aws-sdk-core`, and the Google Cloud deployment needs `googleauth`.